**Do I need a paid Claude plan for break reminders and quiet hours?**

You don't. Break reminders and quiet hours are available in beta on four Claude plans: Free, Pro, Max, and Ultra. A Free user can therefore turn them on just as a Pro, Max, or Ultra subscriber can. A break reminder nudges you after a set amount of daily time with Claude, and quiet hours add light friction during windows you have set aside for other things. Both are optional, and you can always continue past them. To enable them, open Claude on the web or Claude Desktop and go to Settings > Wellbeing (Settings > Time and focus in the older Settings layout).